**A long manual resent on every call: which Claude feature cuts the bill?**

A support bot places a lengthy product manual in its system prompt and sends it to the Claude API with every customer question. Most of the input in each request is that same manual. Large context of this kind can be cached, which lowers cost by as much as 90%. The feature that does this is prompt caching, enabled with `cache_control`. It matches on the request prefix, so altering a single byte in the prefix invalidates all the content that follows the edit.